**Worked example: finding out who unlinked a customer in Claude Platform OAuth (beta)**

A developer runs an app with linked billing, and one customer reports that the link seems to be gone. When the customer was linked, the developer stored two IDs. `uprof_01HV9Z` is the user profile that the developer created in their own organization. `ocon_01HV9Z` is the connection, the record made at linking that ties the customer's Claude organization to the profile.

The developer requests `GET /v1/user_profiles/uprof_01HV9Z` for their app and finds that `connection_status.type` is `disconnected`. The profile was linked at some point and its connections have ended, which the Console would label **Unlinked**. Had the value been `not_connected`, the profile would never have been linked to this app.

Two more fields describe a `disconnected` profile. `last_revoked_at` gives the time at which the last connection ended, and `last_revoked_reason.type` gives the cause. In this case the cause is `revoked_by_admin`, so a member of the customer's organization with the Admin or Billing role unlinked the app. A value of `revoked_by_app_owner` would have pointed back at the developer's side, meaning their organization or back end unlinked the customer. These two reasons are examples and not a complete set.

Suppose the customer links again and the status now reads `connected`. A connection to the app is active, yet that status alone doesn't guarantee that a given request bills the customer. The developer keeps handlers for the `403` codes and both `402` billing errors on every request that bills a customer.